**Carrefour plugin: where the order is finalized**

Carrefour, the grocery shopping plugin in the Claude marketplace, has the user complete the order on the Carrefour.fr website. According to the plugin's listing, this last step takes one click. The French text places the point under the label "Zéro stress" ("Zero stress") and reads "finalisez en un clic votre commande sur le site Carrefour.fr".